Clearer visibility into what customers need, for every team in a business, is the outcome that the Intercom listing in the Claude marketplace claims. The listing says that teams "across your business, not just support" can bring customer data into their workflows. It credits this to the Intercom MCP Server, which opens Intercom conversations, tickets and user data to AI tools.